`request_too_large` is the error code that the Claude API's web search tool returns when the search request is too big, and a long domain filter list is the typical cause. Two related codes also blame the search request: `query_too_long` says the query exceeds the maximum length, and `invalid_tool_input` says a search query parameter is invalid. A fourth code, `unavailable`, differs in kind because it reports an internal error. Each is delivered as an `error_code` within the `web_search_tool_result` block of a 200 response:

```json
{
  "type": "web_search_tool_result_error",
  "error_code": "request_too_large"
}
```